A Python developer working on a genealogy research tool searches the SDK for a class representing "let the server judge each agent action". He finds nothing to import, and when he writes the setting by hand his type checker underlines it.

No class is needed. In the Python, TypeScript and Ruby SDKs, the Claude Managed Agents `auto` permission policy, which has the server evaluate each tool call, is passed as plain data: a dict, an object literal or a hash.

```python
tools = [
    {
        "type": "agent_toolset_20260401",
        "default_config": {"permission_policy": {"type": "auto"}},
        "configs": [
            {"name": "web_fetch", "enabled": False},
            {"name": "web_search", "enabled": False},
        ],
    }
]
```

The underline comes from the installed SDK version. Python and TypeScript type-check `{"type": "auto"}` only from the release that adds it. The wire API accepts the value regardless, so the complaint concerns the local type definitions; upgrading to a release that includes the policy clears it.